**`SamplingMessage` (MCP)**

`SamplingMessage` is the Model Context Protocol (MCP) interface that describes a message issued to or received from an LLM API. Two fields are required: `role`, of type `Role`, and `content`. A third field, `_meta`, of type `MetaObject`, is optional. The interface belongs to the `sampling/createMessage` method and is deprecated as of protocol version 2026-07-28 (SEP-2577), staying in the specification for at least twelve months.

```ts
interface SamplingMessage {
  role: Role;
  content: SamplingMessageContentBlock | SamplingMessageContentBlock[];
  _meta?: MetaObject;
}
```